A tabletop campaign assistant keeps bringing up a villain from a storyline that the game master scrapped. The developer had already removed that conversation with an API call and confirmed that it was gone from the database.

The likely place to look is the memory store. In self-hosted Claude Managed Agents, deleting a session through the API removes the session and its history from your database, and it goes no further. Copies elsewhere stay as they are, such as:

* What the agent wrote to a memory store
* Database backups
* Exported logs and traces

To retire a storyline fully, the developer treats the session delete as one step and handles each of those places separately. For logs and traces, the log pipeline, collector, and tracing backend determine how long they're kept. The server also keeps the deleted session's ID.